A developer at a real-estate startup is trying out prompts for listing descriptions by sending raw requests with cURL. He has already run `ant auth login` on his laptop, and his SDK code picks up the sign-in. His cURL commands still need a credential, and he is about to create a key just for them.

The sign-in from the `ant` CLI works with cURL too, but the token must be added explicitly. Each Claude API request gets this option:

```bash
-H "Authorization: Bearer $(ant auth print-credentials --access-token)"
```

The shell runs `ant auth print-credentials --access-token` and puts the access token into the `Authorization` header after the word `Bearer`. That token is the one the CLI stores for the workspace selected at sign-in. The header belongs on every request, since each call to the Claude API carries its own credential.